**Fallback with fast mode: supported model IDs**

Fallback with fast mode, which governs the speed of an attempt on another Claude model after a refusal, lists twelve supported models.

| Family | Model IDs |
| --- | --- |
| Fable | `claude-fable-5-2`, `claude-fable-5-1`, `claude-fable-5` |
| Mythos | `claude-mythos-5-2`, `claude-mythos-5-1`, `claude-mythos-5` |
| Opus | `claude-opus-5-6`, `claude-opus-5-5`, `claude-opus-5` |
| Sonnet | `claude-sonnet-5-6`, `claude-sonnet-5-5` |
| Haiku | `claude-haiku-5-5` |

Whether a given attempt runs fast still depends on having fast mode on that model.